**Got a 429 from the Claude API while sending very few requests**

*My script makes only a handful of calls a minute, but the prompts are long. Why am I getting a 429, and how do I tell what went wrong?*

A low request count doesn't rule out a rate limit error. The Claude API enforces limits on requests per minute (RPM), input tokens per minute (ITPM), and output tokens per minute (OTPM), and going over any single one of them returns a 429 error. With long prompts, ITPM is the one to check first. You don't need to guess, though: the 429 error describes which rate limit was exceeded, so read its contents. The response also includes a `retry-after` header indicating how long to wait.